A paralegal must cite-check an outline overnight and wants to know which authorities to check first. The deposition-prep skill in Anthropic's claude-for-legal litigation-legal plugin requires Claude to tag every rule reference, case cite and authority with its origin. Citations from a legal research connector carry `[Westlaw]`, `[CourtListener]`, `[Trellis]`, `[Descrybe]` or the MCP tool name. Web-search citations carry `[web search — verify]`, citations recalled from training data carry `[model knowledge — verify]`, and those supplied by the partner or senior associate carry `[user provided]`. Document citations such as Bates or production numbers keep their native source. The paralegal should look to the tags containing `verify`, because the skill says those citations carry higher fabrication risk and should be checked before the deposition. The tags are never to be stripped or collapsed.